**Q: Session threads in Anthropic's beta API: how do I see all of them, and how do I fetch just one?**

Two `GET` endpoints cover this, both nested under the session's path:

```
GET /anthropic/v1/sessions/{session_id}/threads               List Session Threads
GET /anthropic/v1/sessions/{session_id}/threads/{thread_id}   Get Session Thread
```

List Session Threads needs only the `session_id` in its path and lists the threads of that session. Get Session Thread retrieves a single thread, and its path takes two identifiers: the `session_id` of the session and the `thread_id` of the thread. Both endpoints are part of Anthropic's beta API reference and begin with the `/anthropic/v1/sessions` prefix.